Enrolled participants are told when safety news might change the risk/benefit balance or their willingness to stay, when any site has a SUSAR (a serious, unexpected, related reaction), or when new risks lead to a protocol amendment. They get a written summary and a chance to ask questions, and the investigator records the notification. Newly identified risks mean an amended consent form, submission to the institutional review board for approval, and re-consent; withdrawal stays open at all times. Anthropic's clinical-trial-protocol skill places these rules in subsection 8.3.7.